**Q: ant CLI: how do I see which profiles I have?**

Run `ant profile list`:

```bash
ant profile list
```

That is the listing command for profiles in `ant`, the CLI for the Claude API. Each sign-in is stored under a profile, so you end up with several if you've used `ant auth login --profile <name>` for different workspaces. Once you have the name you want, `ant profile get --profile other-ws` inspects that profile, and `ant profile activate default` switches the active profile back to `default`. If your real question is which profile and workspace your commands are using right now, run `ant auth status` and read the rows marked `(active)`.